**How to reconcile valuation methods in the initiating-coverage skill**

Step 5 (Valuation Reconciliation) of Task 3 in the initiating-coverage skill combines separate valuations into one price target. The skill belongs to the equity-research plugin in Anthropic's `anthropics/financial-services` repository. The numbers here come from its made-up example.

1. **Build the summary table.** List discounted cash flow (DCF) analysis, trading comps (peer multiples on an NTM, or next-twelve-months, basis) and precedent transactions (multiples from past M&A deals). Give each a low, base and high per-share value and a weight. Sum the weighted base values and round the total to a price target.

```
Method                  Low     Base    High    Weight  Weighted Value
DCF Analysis            $42     $46     $51     50%     $23.00
Trading Comps (NTM)     $64     $71     $78     40%     $28.40
Precedent Trans.        $70     $79     $88     10%     $7.90
Weighted Average Target                         100%    $59.30

Rounded Price Target: $59.00
```

2. **Compute upside.** Divide the price target by the current price and subtract 1. The example shows 40% from $59.00 / $42.00 - 1.

3. **Explain the weights.** The example gives DCF 50% for high confidence in projections, comps 40% for a robust peer set, and precedents 10% because M&A is unlikely in the near term.

4. **Draw the football field.** This chart shows each method's low-to-high price range as a horizontal bar: blue for DCF, green for trading comps, orange for precedent transactions. Add a red dashed vertical line at the current price and a black solid vertical line at the target.

5. **Value the scenarios.** Set out bear, base and bull cases, each with a probability, revenue CAGR (compound annual growth rate), EBITDA margin, DCF value, comps multiple and weighted-average value. Report the probability-weighted expected value. The template uses 20% bear, 60% base and 20% bull.